**Which Anthropic product was announced for Microsoft Teams after Slack?**

Microsoft Teams was named by Anthropic as the next home for a product that had first launched in Slack, and that product is Claude Tag. In Anthropic's words, "Claude Tag launched in Slack, and is now coming to Microsoft Teams." The order is Slack first and Teams second. That wording presents the arrival in Teams as upcoming rather than as a completed release, and it was published on a claude.com page whose address ends in `claude-tag-teams-waitlist`.